**What the `details` field holds on a `compliance_api_in_use` error**

When the Claude API refuses to disable the Compliance API because the organization has a feature requiring it, the resulting `compliance_api_in_use` error carries a `details` field. Inside that field is an object that repeats the error code:

```
error_code: "compliance_api_in_use"
details: ComplianceAPIInUseErrorDetails
  error_code: "compliance_api_in_use"
```

The Compliance Settings reference names the type of this nested object `ComplianceAPIInUseErrorDetails`.